`/review-contract` is a skill in the legal plugin of Anthropic's knowledge-work-plugins GitHub repository that reviews a contract against an organization's negotiation playbook. Its detailed clause guidance covers six areas: limitation of liability, indemnification, intellectual property, data protection, term and termination, and governing law and dispute resolution. Each area gets two lists, one of key elements to review and one of common issues. The skill assists with legal workflows but does not provide legal advice, and qualified legal professionals should review its analysis before anyone relies on it.